A transit agency's timetable checker can split route reviews among helper agents. Its developer has rules on when to delegate, how finely to split and how to double-check, and must decide where each rule goes.

Anthropic's orchestration mode example for the Claude API divides this in two. An orchestration mode is a session-level switch for parallel subagent fan-out. Its reminders, sent as mid-conversation system messages on models and platforms that support them, are deliberately short: they flip the mode and point to the Workflow tool.

The Workflow tool's description holds the behavioral contract:

- the opt-in rule
- standing consent to run workflows without asking while the mode is on
- granularity guidance for sizing the fan-out
- quality patterns: a verification wave, a completeness critic, multiphase sequencing

So the timetable checker's splitting and checking rules belong in its tool description, and its messages carry only the on or off state.